What the vulnerability is, how to reproduce it, what impact it could have, and how it might be fixed: these are the details Anthropic wants when someone reports a flaw in its Rust SDK. The suggested fix is requested only if the reporter has one, and the report should cover as many of the items as possible. The request appears in the security policy of the Anthropic SDK for Rust, in the anthropics/anthropic-sdk-rust repository.